Larger pages mean fewer round trips when reading a long activity history from Anthropic's Compliance API. Left at its default, the Activity Feed at `/v1/compliance/activities` returns up to 100 activities per response. A client can raise that ceiling as far as 5,000, or lower it to a single entry for a quick test. The page size is chosen in the query string with the `limit` parameter, as in `?limit=1`.